**Bear, Base and Bull cases for projected financials**

Projected figures on an investment banking company profile can be organized into three scenarios, Bear, Base and Bull, arranged in a structured table. That is the instruction Claude receives for projections from fsi-strip-profile, a skill that generates one to four profile slides with PptxGenJS and ships in the investment-banking plugin of the anthropics/financial-services repository that Anthropic hosts on GitHub.